**Is `docker compose down -v` safe in my old self-hosted Claude Managed Agents directory?**

*The upgrade went fine and we're running from the new folder. I figure the old folder is a separate leftover stack, so I can clean it up with `docker compose down -v`.*

Don't run it. The old Compose directory isn't a separate stack: it and the new directory control the same one. Adding `-v` to `docker compose down` deletes the database, so running it from the old folder destroys the data that your upgraded deployment is using, just as it would from the new folder.

The rule also applies during the upgrade itself. When you stop the old release to switch over, use the command without that option:

```bash
docker compose down
```

Hold on to the old archive, images, and settings as well, since a rollback needs them.